**Decision guide: does a request fit the Image Upscaler plugin?**

Image Upscaler is a plugin in the Claude marketplace for making a bigger, sharper version of a picture. Four questions, each answered from the plugin's listing, show whether a given job matches what it is described as doing.

1. **Where is the image?** The listing describes the plugin as working on an image from your MegaScenes library.

2. **What is being asked for?** The plugin has a component named image-upscaler, and its description says to use it whenever a person asks for an image to be "upscaled, enlarged, enhanced, sharpened or made higher resolution". A request phrased in any of those five ways matches.

3. **How much larger, and for what?** The sizes listed are 2x and 4x. The uses named for the plugin are print, wallpapers and 4K screens, and the image-upscaler description phrases the purpose as print or a large screen.

4. **What should come back, and how soon?** The image-upscaler component delivers its result as a finished file. According to the listing, generating that larger file takes seconds.

A person who wants a picture from their MegaScenes library enlarged to 4x for use as a wallpaper matches the listing on the image's location, the wording of the request, the scale factor and the purpose.